**How can I tell from the event stream whether a tool call was allowed, and which policy decided it?**

Read two fields on the tool use event. In Claude Managed Agents (beta), `agent.tool_use`, `agent.mcp_tool_use`, and `agent.custom_tool_use` events record the permission check under any policy:

- `evaluated_permission` holds the outcome: `"allow"`, `"ask"`, or `"deny"`.
- `evaluation` is an object whose `type` names the policy behind that outcome.

The two fixed policies pair up simply. `{"type": "always_allow"}` comes with `"allow"`, and `{"type": "always_ask"}` comes with `"ask"`, meaning the call paused for your approval:

```json
{
  "evaluated_permission": "ask",
  "evaluation": {"type": "always_ask"}
}
```

One platform caveat: on Amazon Bedrock, `agent.custom_tool_use` carries `evaluated_permission` only if one of the agent's custom tools sets a `permission_policy`.